**Steps, sleep or heart rate missing from Claude's answer on Android**

A question like "How active have I been this week?" may come back with no data or only partial data. Plan, location and operating system are worth confirming. The phone has to run Android 14 or a later version, access is currently limited to users in the US, and only Pro, Max, and Ultra plans include it. These three conditions determine who can use the beta Health Connect integration in Claude for Android.